**Troubleshooting: tool use in MCP sampling requests**

These entries concern `sampling/createMessage` in the Model Context Protocol (MCP). Every sampling type they cover is deprecated as of protocol version 2026-07-28 (SEP-2577) and stays in the specification for at least twelve months.

**The model finished without calling a tool.**
Look at `ToolChoice`, whose optional `mode` governs tool selection. With no `mode` set, the default `"auto"` applies and tool use is left to the model. `{"mode": "required"}` obliges it to use at least one tool before completing. If the value is `"none"`, the model MUST NOT use tools at all.

**A rebuilt conversation message is incomplete.**
A `SamplingMessage`, the record of a message issued to or received from an LLM API, cannot omit `role` (a `Role`) or `content`. Only `_meta`, a `MetaObject`, may be absent.

**A parser fails on `structuredContent`.**
This optional field of `ToolResultContent` (the block that returns a tool's result to the assistant) is not always an object. Arrays, strings, numbers, booleans and null are equally valid, and the field may be missing. If the tool declared a `Tool.outputSchema`, compare the value with it, because the value SHOULD conform to that schema.

**Follow-up requests have lost their tool metadata.**
Check whether the client strips `_meta` while copying earlier turns. Both `ToolUseContent` (the assistant's request to call a tool) and `ToolResultContent` have an optional `_meta`, and clients SHOULD carry it along when those blocks are included in subsequent sampling requests. Keeping it enables caching optimizations.